To fake a memory, Hannah, a freelance developer, has been gluing all earlier questions and answers onto the front of each new prompt she sends her Python research agent. It is clumsy, and she suspects there is a proper way to pick a conversation up again.

The Claude Agent SDK already writes each session (prompt history, tool calls and results) to disk, and `resume=` continues one. What it needs is the SDK's own session ID, which the SDK generates and Hannah cannot pick.

The server in the Claude Cookbook recipe "Hosting your agent" shows the sequence. On the first turn it reads the SDK messages and learns the session ID from that turn's `ResultMessage`. It records the ID against the caller's `session_id`. When a follow-up request arrives for the same conversation, it looks the ID up and passes it to `resume=`.